**When the exam misses what a child knows**

A village volunteer tutors a boy who can describe every local bird yet keeps failing textbook tests. She wonders whether anyone in education thinks testing should begin with the child.

Madhav Chavan, co-founder of the education nonprofit Pratham, made that argument in Anthropic's customer story about Pratham. "Instead of asking children questions about the curriculum, ask them what they know," he said. In his view, this flip could turn the education system from a filtration mechanism into one that offers differentiated pathways based on a child's interests and background knowledge. He added: "Before AI, this was not possible."

Chavan described this as a future direction. He sees assessment as a starting point for a system in which students could eventually be tested on any topic, beyond what the curriculum prescribes, and receive a credential for what they actually know.